The terminal that a developer keeps for a self-hosted Claude Managed Agents server holds a setting that programs other than the `ant` CLI also read. In that terminal, `ANTHROPIC_BASE_URL` carries the server's URL, for example `https://cma.example.com`. Two tools must stay out of this terminal because they read the variable as well: Claude Code and `docker compose`.